**Do my chats and comments from claude.ai/design carry over into Claude?**

No. When Anthropic closed the standalone Claude Design site at claude.ai/design on December 14, 2026, and built Claude Design into Claude, it stated that chats and comments from the old site don't move over and can no longer be read. Projects are handled differently from chats and comments: if you still have projects from claude.ai/design, the Help Center describes how to move or download them before they're deleted. Going to claude.ai/design today opens Claude.